Ingrid is planning a sprint in which two developers will build a Claude Code plugin, and she needs a sensible order for the tasks. Anthropic's plugin-dev toolkit describes a development workflow of five stages. The first is Design Structure, covering the manifest and layout with the plugin-structure skill. Add Components follows, covering commands, agents, skills and hooks, and here all of the toolkit's skills provide guidance. The third stage, Integrate Services, connects MCP (Model Context Protocol) servers with the mcp-integration skill. Add Automation comes fourth, handling hooks and validation with the hook-development skill and its utility scripts. Test & Validate closes the sequence. Ingrid can make each stage a milestone and note its skill beside it.